A developer for a choir's rehearsal app adds a feature that lists who has joined the Zoom call. The method name is spelled correctly, yet the call throws an error while the app's older features still work.

She likely left the method out of her setup call. In the Zoom Apps SDK, only APIs listed in `config({ capabilities: [...] })` are available, and calling an unlisted API throws an error. The same rule applies to event listeners, the handlers for SDK events such as `onAuthorized`. The zoom-apps-sdk skill in the partner-built Zoom plugin for Claude counts this among its critical gotchas.

The fix is to list every method and event the app uses:

```javascript
await zoomSdk.config({
  capabilities: [
    'getMeetingContext',
    'getMeetingParticipants',
    'authorize',
    'onAuthorized'
  ],
  version: '0.16'
});
```

Capabilities must also match the OAuth scopes enabled in Zoom Marketplace. `getMeetingParticipants` requires `zoomapp:inmeeting`.